Abdullah Moyo, an independent bug bounty hunter, is filling in Anthropic's form late at night. He plans to send rough answers now to get in the queue, then polish them tomorrow or withdraw the whole thing if he changes his mind.

That plan does not work with the Cyber Verification Program (CVP), Anthropic's program for verified security professionals, in which individuals like him can apply for the Defense Access tier. A CVP applicant can review and edit answers up to the moment of submitting. After submission, the application cannot be edited and it cannot be canceled.

Abdullah should therefore finish and check every answer before he submits. If the application is not approved, he can reapply after seven days.